Before calling the Zoom REST API, the partner-built Zoom plugin's Node.js chaining example needs an access token, and three environment variables supply what the exchange requires. `ZOOM_CLIENT_ID` and `ZOOM_CLIENT_SECRET` are joined with a colon and base64-encoded into a Basic authorization header. `ZOOM_ACCOUNT_ID` becomes the `account_id` query parameter, sent next to the grant type `account_credentials`. The POST goes to Zoom's token endpoint from the function `getAccessToken`.

```js
const res = await fetch(`https://zoom.us/oauth/token?${params}`, {
  method: 'POST',
  headers: { Authorization: `Basic ${basic}` },
});
```